`ask_when_auto_mode_cannot_check` is an option for auto permission mode that version 0.2.194 of the Claude Agent SDK for Python added. It is off by default. In auto permission mode, tool calls that need the safety check are refused whenever the CLI cannot reach that check. Turning the option on sends those calls to the `can_use_tool` permission callback instead, with `context.auto_mode_unchecked` set to `True`, so that a person can decide. Inside the callback, such calls can be recognized like this:

```python
if context.auto_mode_unchecked:
    ...  # let a person decide on this tool call
```